`for (let attempt = 0; ; attempt++)` is the retry wrapper around a streaming beta tool runner in the Claude TypeScript SDK. The loop has no condition of its own. It ends through the `break` that closes a successful `try`, or through a rethrow in `catch` once `attempt >= 2`. Each completed turn resets `attempt`, so only back-to-back failures count toward the cap.

```typescript
for (let attempt = 0; ; attempt++) {
  try {
    for await (const messageStream of runner) {
      await messageStream.finalMessage();
      attempt = 0;
    }
    break;
  } catch (err) {
    if (err instanceof Anthropic.APIError || attempt >= 2) throw err;
    runner = client.beta.messages.toolRunner({ ...runner.params });
  }
}
```